**Fail on a history edit, or carry on without the reasoning**

Claude Fable 5.2 offers two outcomes when resent thinking blocks no longer match the conversation's `system`, `tools` or earlier messages. Rejecting the request suits production code in which such a mismatch always indicates a bug, and it happens by default. Continuing without the affected blocks buys time to fix the edit, but it can raise output tokens and shouldn't become permanent. The choice is made with `thinking.block_binding.prefix_mismatch_behavior`: `"error"` rejects, and `"drop_block"` continues, provided the `anthropic-beta` header includes `thinking-binding-controls-2026-08-01`.